**The Identity and access page in the Claude for Government tenant admin portal**

Identity and access is the tenant admin portal page that deals with how people get into Claude for Government. On it, tenant administrators connect single sign-on, manage the token used for SCIM provisioning, and write routing rules, which decide the organization each user is placed in. The page also helps them find out why a particular person cannot sign in.